When the token endpoint answers `invalid_grant` to a Linked billing code exchange (Claude Platform OAuth, beta), the redirect URI or the PKCE verifier was wrong, or the code had expired or been used already. A wrong redirect URI or verifier consumes the code, so correcting the value and retrying won't help, and the customer has to approve again. A timeout is handled differently: send the same code once more.